**I wrote a long prompt, hit send, and got "Your new session couldn't start." Did I lose everything I typed?**

No. When a Claude Code cloud session shows that notice, your prompt goes back into the box you sent it from, ready to send again. What to do first depends on the cause.

If the connection was lost, check your internet connection along with any VPN or proxy you use, then send the prompt again. If it was a server error, wait a moment before resending. Should the notice come back after that, visit status.claude.com.